**Safety blocks and freshness banner in `daily-production-report`**

The `daily-production-report` skill in Claude for Manufacturing puts safety directly under the page title, which names only the site and the production day. Lockout lines always come first. Next is any safety-flagged diagnosis record, then a section headed exactly "Blocked — safety status unknown", listing every diagnosis record held out of the rankings. The freshness banner is required, sits directly under these blocks and is never a footnote. It states the shifts the day actually holds, and a day with fewer shifts than usual says so and is not a complete plant day.